# Worked example: leaving a bootstrap server for the Enterprise Admin Console

An IT team serves its Claude Desktop configuration from a bootstrap server and wants to manage it in the Enterprise Admin Console. Its inference provider isn't the Claude API, so it can keep that provider; the Claude API is the one provider that a fleet can't carry over. The team requests an organization, connects its identity provider, and sets aside a test device for a first run.

**Source file.** The console reads JSON, `.reg`, `.mobileconfig`, and XML `.plist` files. For this fleet, the file to import is the JSON that the bootstrap server returns. Had the team written the JSON by hand, the keys would need to sit at the top level with the exact names from the configuration reference.

**Telemetry.** The default flips in this move. Essential and non-essential telemetry are both off with a bootstrap server and both on with the console. The team wants the old behavior, so on the **Telemetry & updates** page under **Organization settings > Desktop 3P** it turns on **Block essential telemetry** and **Block nonessential telemetry**.

**Scheduled tasks.** A migrated task that was turned on and arrives on **Auto** starts in Auto mode at its next scheduled time, with no prompt to the user. The team prevents that before sign-in by turning off **Allow Auto mode** (`autoModeEnabled`) on the **Capabilities** page and in every permission policy that enables it. The cost is that no session or task can use Auto mode.

**Remaining profile.** The bootstrap keys are deleted. A profile that sets only app-behavior keys and `forceLoginOrgUUID` can stay, and laptops that need a network proxy keep their network proxy keys.